**My DELETE on a Code Artifact in the Claude Compliance API returned 200. As I understand it, that confirms the deletion has started, while the content may still be getting removed. Correct?**

Yes, that reading is right. The endpoint in question is the Claude Compliance API's "Delete Code Artifact" call:

```
DELETE /v1/compliance/apps/code/artifacts/{artifact_id}
```

A 200 response from it means that the deletion is initiated and the Artifact is claimed. Removal of the content completes asynchronously, which means it finishes separately from the request, so the 200 does not confirm that the content is already gone. The delay does not make the call reversible: it permanently deletes the Code Artifact and all its versions, and it cannot be undone.